**Look for a saved profile ID before creating one**

Before setting up a customer for Claude Platform's Linked billing beta, check whether their record already holds a profile ID. If it does and the profile isn't archived, skip creation. Each Claude organization that will link needs one user profile, your organization's record for that customer, and each create request makes a new one no matter what you sent before. When none exists, send a name plus your own customer ID, then store the returned ID. The customer ID goes in `external_user_details` as `reference_id`.